For a complete run through commit, push and pull request in Claude Code, the skill to use is commit-push-pr. When the task is only to create a git commit with a proper message, the skill named commit fits. Both Git workflow skills are delivered by the official commit-commands plugin, according to the skills reference that accompanies claude-automation-recommender in the claude-code-setup plugin.